Compliance Settings in the Claude API is a singleton resource, meaning that each organization has exactly one. Because there is never more than one to choose from, the resource is addressed without an identifier. The full path for retrieving it is `GET /v1/organizations/compliance_settings`, with no ID segment after `compliance_settings`.